**Caching a long user prompt in Python**

A long prompt that a user message will repeat across requests to Claude on Amazon Bedrock can have its processing stored and reused through prompt caching. Order inside the `content` list matters, since only what precedes the marker is cached. The text goes in first, and the marker follows as its own part:

```python
user_message = {
  "role": "user",
  "content": [
    {"text": "..."},
    {"cachePoint": {"type": "default"}}
  ]
}
```

That second entry is the cache point, identified by the key `cachePoint` with type `default`.